**Direction matters for thinking-block carryover with Claude Sonnet 5.6**

Carryover of thinking blocks, the blocks that store a model's reasoning, works differently in each direction on the Messages API.

* **Into Claude Sonnet 5.6:** only from Claude Sonnet 5.5 or earlier, Claude Opus 5.5 or earlier, and Claude Haiku 5.5 or earlier.
* **Out of Claude Sonnet 5.6:** only to Claude Opus 5.6.

A conversation that leaves and later comes back lets Claude Sonnet 5.6 read the blocks it wrote. Blocks that a target model can't read are dropped without being billed, so keep sending the whole history.